**Decision guide: does path B fit this quote line?**

Path B of `rfq-to-quote`, a skill in the Claude for Manufacturing plugin, models a quote line by adapting a prior part's Fusion model in a new document. When it does not fit, the line falls back to C2, which builds the part from the customer's drawing in a fresh new document. The plugin's `adapt-prior-model.md` gives the tests.

**Is Fusion available at all?** If not, this is no path B fallback. The result is a hand-entered feature list from the drawing, or no design step.

**Is the prior model usable?** A model that is not on file, cannot be found or cannot be opened by the user sends the line to C2.

**Does it have unsaved changes?** The first read-only inspection checks this, alongside name, document reference, version number, parameters, bodies and sketches. Claude is told to stop and ask the user to save or discard the work, because a save-as would copy it into the new document. Left unresolved, it means C2.

**Is every difference from the drawing a driving parameter of the prior model?** A feature that only one of them has, or a dimension that no driving parameter controls, rules path B out. Even when path B fits, each dimension and tolerance comes from the drawing and cites its view and zone; no tolerance is carried over from the prior part.

**Did regeneration succeed, and does the read-back match?** A failed feature is reported with its cause and leads to C2. So does a read-back that disagrees with the drawing.

After a fallback, the geometry estimate carries:

```
geometry_path: C2
origin: built_from_drawing
base_model_ref: null
```

The fallback and its reason become the first entry in `questions_for_estimator`, so that they are seen at Gate 3.